**Q: I've got our Claude Desktop config file. How do I load it into the admin console, and will our API keys come along?**

They won't. API keys and bootstrap keys are among the values the Enterprise Admin Console can't store, and it lists such values during the import. The steps:

1. Open **Organization settings > Desktop 3P > Connection** and click **Import configuration…**.
2. Pick the file, or paste its text.
3. Read through the changes and the list of values that can't be stored.
4. Confirm that no secret sits in the file's request headers, then click **Replace configuration**.

If the connection in your file can't be stored, the console leaves your saved connection in place.